**Rotating the upstream proxy token in Sandbox Runtime**

Replacing the bearer token for an upstream proxy is possible because Anthropic Sandbox Runtime's standalone proxy rereads the token file every time it opens a tunnel. The safe method is to write a new file and rename it over the old one; a request that catches the file half-written will fail. A pipe is not accepted in place of the file. If the file is bad at start-up, a warning goes to stderr and each request gets a 502 until a token is present. Only the parent ever receives the token, in a `Proxy-Authorization: Bearer` header sent by `srt-proxy`.